**Q: The Claude Console rejected my new redirect URI and gave me no DNS record to add. The Linked billing app is In review. Bug?**

This is expected if the URI is on an unproven domain. While a Linked billing app's status is **In review**, the homepage and every redirect URI that isn't local must already be on domains that your organization has proven. Otherwise, the Console refuses the change and doesn't ask you to prove a domain. To move to an unproven domain, wait until the review ends.

Testing is looser: for an app in testing, the Console checks for proven domains only when you publish. Local redirect URIs are those on `localhost`, `127.0.0.1`, or `[::1]`. Linked billing is part of the Claude Platform OAuth beta.